Setting the `data` of a `Base64ImageSource` shows the choice that the Anthropic PHP SDK offers when creating value objects. The builder style instantiates the object and then sets the field, as in `(new Base64ImageSource())->withData('U3RhaW5sZXNzIHJvY2tz')`. That form is supported, but the recommended style for Claude API code in PHP passes fields as named parameters to a static constructor called `with`, as in `Base64ImageSource::with(data: 'U3RhaW5sZXNzIHJvY2tz', ...)`, where `...` marks the remaining named parameters.